Anthropic's Claude Cowork deployment guide advises defining success before a pilot starts, and doing so among the relevant stakeholders. It illustrates the point by contrasting two possible goals. "Hours saved per week" is measurable, the guide notes, while "transformation" is not. The recommendation is part of the guide's advice on structuring the evaluation of a pilot.